Almost every bedtime story from a Claude-powered children's storytelling app passes the basic format check. What the developer wants is better writing, scored by a judge, without losing passes or raising cost. His homemade script crowns whichever round tops the pass rate, so it keeps picking dull stories.

In the eval hill-climbing loop for Claude apps (`/claude-api hillclimb`), the `goal` field of the state file `_state.json` settles this. It names the metric or perf field being optimized, its direction, and the metrics that must be held steady:

```json
{ "goal": {"target": "quality", "direction": "higher", "hold": ["pass", "cost_usd"]} }
```

The `best` entry, which records the winning round, is chosen against that goal. It is not chosen blindly by the report's headline metric, which here is the binary `pass` score. A round can therefore lead the headline and still not become `best`.